A marketing analyst is writing instructions for Claude on building campaign reports. A colleague has already written separate instructions for formatting charts, and the analyst wonders whether the two sets could ever be in play on the same request.

They can. Anthropic's "Complete Guide to Building Skills for Claude" lists composability as a core design principle of skills, the folders of instructions built around a SKILL.md file. Claude can load multiple skills simultaneously. The guide's advice follows from that: "Your skill should work well alongside others, not assume it's the only capability available." For the analyst, this means writing the report skill with the expectation that another skill, such as the colleague's chart skill, may be loaded at the same time, and avoiding instructions that treat hers as the only one Claude has.